`/run` is a skill bundled with Claude Code that launches your project's app and drives it, so you see a change actually working and not only passing tests. Its companion skill, `/run-skill-generator`, writes a skill specific to your project. That per-project skill teaches both `/run` and `/verify` how to build the app, launch it, and drive it starting from a clean environment.

```text
/run-skill-generator
```